**Q: Claude called my help center search tool. I was going to return the results with a line of text on top, like "Found 2 articles:". Is that fine?**

Leave the line out. When Claude asks for a search, your app runs it and replies with a `tool_result` that contains a `search_result` block for each article found. That `tool_result` can't contain anything else, such as text. Add it in another user message and send the conversation back to the Claude API. Each block inside has this form in Python:

```python
{
    "type": "search_result",
    "source": "help.example.com/returns",
    "title": "How to return an item",
    "content": [
        {"type": "text", "text": "Start a return from the Orders page. Returns are free."}
    ],
    "citations": {"enabled": True},
}
```

Enable citations on every search result, since a mix returns an error.